A teaching assistant wants a single page where students can move ideas around, mark what they know and take away a question to ask Claude. He wonders where each piece of such a page should go. The concept-map template of the playground skill, part of the Playground plugin in Anthropic's anthropics/claude-plugins-official repository, gives a layout for this kind of playground, which is a self-contained interactive HTML file. The top area is a canvas holding draggable nodes and the edges between them, with a tooltip on hover. Two panels sit below the canvas. One is a sidebar containing knowledge levels, connection types, a node list and actions. The other is the prompt output panel, which shows the generated prompt and has a Copy button so that the user can paste it back into Claude.